Running all eval cases plus their graders in every round gets expensive when agent runs are long. Teams may therefore agree on a budget and stop rule up front, test quickly on a small subset outside the main loop, and reserve the full set for changes that merit confirmation. Versioned releases are recommended so each result traces to a version, and labels often need fixing too: a claims reviewer might mark "approve" where the agent correctly denied under an updated policy. This guidance comes from the hillclimbing step of the agent playbook by Anthropic's forward deployed engineering team.